**Q: I keep hearing about "skills" for Claude. What is a skill, physically? Is it a file, an app, some kind of plugin?**

A skill is a folder. Anthropic's "Complete Guide to Building Skills for Claude" defines it as a directory with one required file and three optional subfolders. The required file is `SKILL.md`, which holds the skill's instructions, written in Markdown with YAML frontmatter. The three optional folders are `scripts/`, `references/` and `assets/`, which carry executable code, documentation and output materials respectively. Because only `SKILL.md` is required, the smallest possible skill is a folder with that single file inside it, and a builder adds the other three folders only when the skill needs them.